**Order of blocks around a progress update**

A progress update (Claude API beta; supported models include Claude Opus 5.6) is a note held in a separate `thinking` block with a signature of its own. It follows any reasoning block and directly precedes the `tool_use` or `server_tool_use` block it introduces.

```json
{
  "content": [
    { "type": "thinking", "thinking": "", "signature": "EqMBCkYICxIM..." },
    {
      "type": "thinking",
      "thinking": "Tokens in auth.py last an hour. Checking whether session.py refreshes them.",
      "signature": "Es8CCkYICxIM..."
    },
    {
      "type": "tool_use",
      "id": "toolu_01A09q90qw90lq917835lq9",
      "name": "read_file",
      "input": { "path": "session.py" }
    }
  ]
}
```

Here the first block is reasoning with empty text, and the second is the update.